**Q: Getting a `404` when I create an enrollment link. The profile ID is definitely correct. What now?**

When the user profile ID is right, check two things. Confirm that you accepted the Platform Zero Data Retention terms, and confirm that the organization is set to **Customer use** in the Verification Portal. Those are the checks on Claude Platform for a `404` on an enrollment link that lets an end customer apply to Anthropic for zero data retention. Access can take a few minutes, so if both look right, wait briefly and try again. If the error continues, ask your Anthropic account team.